Dmitri, on call for an observability stack, notices that no Claude spans have reached his collector since morning. He wants to know whether Anthropic's side tried to send them and what went wrong.

The Claude API's telemetry destination object, which describes a registered OpenTelemetry endpoint, reports delivery results under `delivery_health.traces`. That nested object holds `last_error`, `last_error_at`, and `last_success_at`.

`last_error` describes the most recent failed delivery, with messages such as `timeout`, `TLS failure`, or `HTTP error (status 503)`. It and `last_error_at` are null until a delivery first fails, and they always change together. A later success does not clear them, so Dmitri compares the timestamps: if `last_success_at` is later than `last_error_at`, a delivery has succeeded since that failure. `last_success_at` stays `null` until the first successful delivery.